On slow hotel Wi-Fi, a wedding-seating planner sometimes loses the opening lines of its agent's reply. The developer's Python code sends the request to a Claude Managed Agents session and connects to listen afterward.

That order is a race. The session event stream (beta, header `managed-agents-2026-04-01`) delivers only events emitted after the stream opens. Anything the session emits between the send and the connection never appears on that stream. Swapping the two steps closes the gap: open the stream, then send the `user.message` event from inside it.

```python
with client.beta.sessions.events.stream(session.id) as stream:
    client.beta.sessions.events.send(
        session.id,
        events=[
            {
                "type": "user.message",
                "content": [{"type": "text", "text": "Seat the guests at twelve tables"}],
            },
        ],
    )
    for event in stream:
        if event.type == "session.status_idle":
            break
```

Because the stream is already open when the message goes out, the earliest events reach the loop.